**`Missing argument in parameter list.` from `iex` while installing Claude Code**

This PowerShell parse error, when it quotes HTML or CSS, means the Claude Code install downloaded a web page and `iex` attempted to run it as PowerShell:

```text
iex : At line:1 char:2310
+ ... igin="anonymous"/><script type="text/javascript">!function(o,c){var n ...
Missing argument in parameter list.
...
```

Depending on PowerShell version and system language, you may instead see `Missing expression after unary operator '--'` or a `ParserError` with `ParseException`. Switching to `-OutFile install.ps1` won't fix it, because the file you save is that same page.